**Surely the Ruby gem refreshes my CLI login in the background? I'm planning a long-running process on top of `ant auth login`.**

It doesn't, so plan around that. Signing in with `ant auth login` stores an access token, and the Anthropic Ruby SDK leaves the renewal of that token to you. When the token expires, your requests to the Claude API start failing with an authentication error.

For a long-running process, the renewal has to come from outside the SDK. This command renews the token if it has expired or expires within 2 minutes:

```bash
ant auth print-credentials --access-token > /dev/null
```

The Ruby SDK picks up the saved token on its next request.